Halfway through a long afternoon of debugging, Tomás found that Claude Code could no longer reach the MCP server that connected it to his team's issue tracker, and he wasn't sure where to look. Claude Code 2.1.273 (September 15, 2026) addressed two versions of this problem. It added a notification for the case where an MCP server disconnects mid-session and automatic reconnection gives up; that notification points to the `/mcp` command. The same release improved the error shown when an MCP server's sign-in expires during a session, so that it explains how to re-authenticate, again with `/mcp`. In either case, the step for Tomás is to type this in his session:

```
/mcp
```